Buyers at a distribution company complain that vendor portals email them a single-use number at each login. They switch to the inbox, copy the number, and switch back to the browser in Claude Desktop.

Their administrator can look at `builtinBrowserSignInCodesEnabled`, which Claude Desktop v20.10192.0 (2026-12-29) added for third-party (3P) deployments. When it was `true`, Claude could find a one-time sign-in code in connected apps, such as email, and offer it in the built-in browser. The user approved each code. The setting was off by default, so the administrator has to set it to `true`, and it was not in the Enterprise Admin Console. One consequence to know before enabling it: the code stayed in the chat and in its logs.